# Questions and Answers: SEO and Content Metrics in the Performance-Report Skill

**Where are these metrics defined?**
They appear in the "Metric Definitions and Benchmarks" reference of the performance-report skill, part of the marketing plugin in Anthropic's knowledge-work-plugins repository. SEO/organic search and content marketing are two of its six areas. The other four are email marketing, social media, paid advertising (search and social), and overall marketing/pipeline.

**Does it give benchmark ranges for SEO or content?**
No. Each metric gets a definition and an explanation of what it tells you, and benchmark ranges appear only for email.

**Which SEO metric tests titles and meta descriptions?**
Organic click-through rate does, calculated as clicks / impressions in search results.

**What does the number of pages indexed reveal?**
It points to crawlability and site health.

**What else does the SEO list hold?**
It includes organic sessions, keyword rankings, backlinks and top entry pages. Domain authority is a third-party authority score, page load speed is measured as time to interactive, and organic conversion rate is organic conversions / organic sessions.

**How is bounce rate defined for content?**
It is single-page sessions / total sessions, and it shows content-audience fit and user experience (UX).

**How is content ROI worked out?**
Revenue attributed to content is divided by content production cost.

**Which other content measures are tracked?**
The skill also lists pageviews, unique visitors, average time on page, scroll depth, social shares, backlinks earned and the leads attributed to content.